`new_otlp_resource_attributes` and `previous_otlp_resource_attributes` describe the OpenTelemetry resource attributes after and before a change logged by `org_cowork_otlp_settings_updated`, the Claude Compliance API activity for Cowork export settings. `<redacted>` means the attributes were set and their value is not recorded, and an empty string means they were cleared. Both fields can read `<redacted>` even though the attributes changed. `previous_otlp_resource_attributes` may also be `<unavailable>`, meaning that whether the attributes were set is not recorded.